**`sandbox.failIfUnavailable` on Windows**

`sandbox.failIfUnavailable` is a key in the Claude Code HIPAA settings example (anthropics/claude-code on GitHub). Claude Code's sandbox can't run on native Windows or WSL1, so this key makes Claude Code exit at startup on those systems. The example has Windows organizations decide where each copy goes before editing. The terminal runs in WSL2 with the full file inside the distribution. The Code tab and Cowork get a copy with the `sandbox` block removed, deployed to:

```
C:\Program Files\ClaudeCode\managed-settings.json
```